Marcus is a backend developer at an insurance broker, and he wants to call Claude from an internal quoting tool. He asks the colleague who administers the company's Claude Enterprise organization for a key. She searches her usual admin screens, then checks the identity provider, and finds no key in either.

API keys and developer access live in Claude Console. It runs as a separate organization with its own admin model, apart from the Claude Enterprise organization that she administers. Neither Claude Enterprise's Organization settings nor the identity provider, such as Okta or Microsoft Entra ID, governs API access.

Marcus's request therefore goes to whoever administers the company's Claude Console organization, where API access is managed. Changing his group membership or his group's permissions on the Enterprise side is not the way to handle it.